# Build along: a command-line Message Batches viewer with the Anthropic TypeScript SDK

The tool below prints Message Batches from the Claude API one page at a time, marks each page, and accepts a `--verbose` flag.

```typescript
import Anthropic from "@anthropic-ai/sdk";

const client = process.argv.includes("--verbose")
  ? new Anthropic({ logLevel: "debug" })
  : new Anthropic();

let page = await client.messages.batches.list({ limit: 20 });
let n = 1;
console.log(`Page ${n}`, page.data);

while (page.hasNextPage()) {
  page = await page.getNextPage();
  n += 1;
  console.log(`Page ${n}`, page.data);
}
```

**Why the list call is awaited.** Awaiting yields a single page object whose `data` holds the items. `hasNextPage()` reports whether more remain, and `getNextPage()` fetches the following page. A tool that wanted one flat list would write `for await (const messageBatch of client.messages.batches.list({ limit: 20 }))`, which crosses page boundaries automatically.

**Why there are two constructors.** The `logLevel` option beats the `ANTHROPIC_LOG` environment variable. With `--verbose`, the tool shows all log messages whatever the variable says, and sensitive data in request and response bodies might appear among them. Without the flag, `ANTHROPIC_LOG` decides. If that is unset too, the default `'warn'` prints warnings and errors.

**Adding more flags.** A middle setting could use `'info'`, which adds info messages but no debug messages. For less output, `'error'` keeps only errors and `'off'` shows no log messages.

**What a `--quiet` flag can't promise.** Deprecation warnings may print at any level, even `'off'`. If the tool later sends Messages requests, warnings about a deprecated model or `thinking` setting are written with `console.warn`, whether or not a custom logger is in place.